**Two engineers, two hosts: a conversation about a Claude Enterprise MCP tunnel on Docker Compose**

Noor and Tomasz were removing a Claude Enterprise MCP tunnel whose stack was installed with Docker Compose on two hosts. Their Owner had already removed the connectors in claude.ai.

"Can I run everything from my home directory?" Tomasz asked.

"No. Compose commands run in the install's deployment directory," Noor said. "Each install gets handled with its own name and directory, and we have two installs, so we do it twice. Start with this."

```bash
docker compose stop tunnel-client && docker compose down
```

"So that stops the tunnel client and then removes the containers. Is this host stopped?"

"Check two more things. If the install has a daily renewal on the host's schedule, take it off. Then run `docker compose ls -a`."

The listing showed a second project, `tunnel-old`, from the same directory. Noor had him repeat the stop command with `-p` and the project name after both occurrences of `docker compose`:

```bash
docker compose -p tunnel-old stop tunnel-client && docker compose -p tunnel-old down
```

They stopped the second host the same way, and the Owner then revoked the tokens and archived the tunnel. Tomasz began typing `rm -r data`.

"Spell out the whole path," Noor said. "It protects any other directory called `data`."

```bash
sudo rm -r /path/to/mcp-tunnel/data
```

"The tunnel is archived. Why delete this at all?"

"The stored credentials include the certificate authority. We delete them on every install so a new install doesn't use that CA again."

"And our backup copy?"

"That gets deleted when no install uses the CA, which will be true after we finish the other host."